It is late on a Friday, and Malik, the only operations person at a small edtech company, wants a single terminal command to link a new Claude workspace to the trace collector. He has started drafting a JSON payload and isn't sure what belongs in it.

No payload is needed. The Claude API's beta endpoint Add a Telemetry Destination Workspace takes both IDs in the path, so the POST has no body and the request sends `Content-Length: 0`:

```bash
curl https://api.anthropic.com/v1/organizations/telemetry_destinations/$DESTINATION_ID/workspaces/$WORKSPACE_ID \
    -X POST \
    -H 'Content-Length: 0' \
    -H 'anthropic-version: 2026-10-21' \
    -H "Authorization: Bearer $ANTHROPIC_API_KEY"
```

`$DESTINATION_ID` is the `tdst_...` ID of the telemetry destination, the target that receives spans, and `$WORKSPACE_ID` is the `wrkspc_...` ID. Spans start flowing if the destination's list is `include` and stop if it is `exclude`.